**How can I see what a Claude Code plugin contains and how many tokens it costs me?**

*I installed a plugin called formatter and have no idea what it adds to my sessions. Is there a shell command for that?*

Yes. Run `claude plugin details <name>` from your shell or a script, outside a Claude Code session. It shows the plugin's component inventory, meaning the pieces the plugin contributes, along with its projected token cost. For your plugin:

```bash
claude plugin details formatter
```

The `<name>` argument can be the plugin's plain `name` or the qualified `name@marketplace` form, such as `formatter@my-marketplace`. When two marketplaces offer a plugin with the same name, use the qualified form. The plugin must be loaded, and an installed plugin like yours meets that condition.